**Newbie here building a recipe app. Can Claude Opus 4.7 look at a photo of my fridge, draw a dish, and know this year's food trends?**

It can take the photo but cannot return a drawing. Claude Opus 4.7 accepts text and images as input, and its output is text. Send the fridge picture with a question and you get a written answer, such as a recipe.

On recency, Claude Opus 4.7 has a reliable knowledge cutoff of January 2026 and a training data cutoff of January 2026. The reliable knowledge cutoff is the date through which a model's knowledge is most extensive and reliable. Trends that appeared after January 2026 fall past both dates, so include that material in the prompt if your app depends on it.